Halfway through a terminal session with Claude, a web developer named Lucas wants to see his running server, look over what changed in the code, and check on his pull request in one place.

Claude Code runs directly in the Claude desktop app. There he can preview running servers, review local code changes, and monitor pull request status without leaving the app.

He does not need to start over. This command brings a Claude Code CLI (command-line) conversation into the desktop app:

```
/desktop
```

The work moves with him afterward too, since it can also continue from the web or from his phone. Claude Code is available on the Pro, Max, Ultra, Team, and Enterprise plans.